**I finished the optimization loop for my Agent Skill's description and picked a winner. What do I actually do with it now?**

Put it into the skill itself. Open the skill's `SKILL.md` file and replace the value of the `description` field in its frontmatter with the text you selected. That field is the primary thing agents read when deciding whether to load your skill for a task.

Make sure you copy the right version. The best description is the iteration with the highest validation pass rate, meaning the share of your held-out test queries that passed, and it may not be the last one you produced. After updating the field, confirm that it is under 1024 characters and that the skill triggers as you expect.